**Why a non-streaming Java call stops after 10 minutes**

Ten minutes is how long a non-streaming Claude API request can run in the Anthropic Java SDK before it times out, assuming no custom setting. A developer who sees an attempt of an unstreamed `client.messages().create(...)` call time out at that mark has reached the SDK's default request timeout. For work expected to run long, streaming is the approach to consider.